`IMeetingRecordingController` is the interface through which the Zoom Meeting SDK provides local recording, according to the Windows local recording guide in the meeting-sdk skill of the partner-built Zoom plugin (GitHub repository anthropics/knowledge-work-plugins). A recording made through it captures the meeting's video and audio and stores them on the local disk as MP4 files. The guide's C++ example keeps a global pointer to the controller:

```cpp
IMeetingRecordingController* g_recordController = nullptr;
```